A client sending a cease-and-desist letter may want the use to end, a report of sales, profits and volumes to set a damages baseline, inventory destroyed or recalled, or a monetary settlement. It may instead, or also, want a domain, account, mark or copyright handed over, a public correction, or a written promise of compliance by a given date. Picking the actual remedies from these seven is the job of Step 4 in `/ip-legal:cease-desist --send`, the drafting mode of the `cease-desist` skill in Anthropic's claude-for-legal repository.